**Before running the Helm install for a Claude Platform MCP tunnel, is there any identity setup to do? I wasn't planning to touch the `setup` values.**

Yes. Leaving them alone gives you `setup.enabled: true`, which the chart calls Managed mode and which is otherwise known as programmatic access or the programmatic flow. That default requires a Workload Identity Federation rule with the `workspace:manage_tunnels` scope, because the setup component authenticates to the Tunnels API through federation to provision credentials. In this mode, no long-lived secret is copied by hand. If you don't have such a rule, the alternative is External mode (`setup.enabled: false`), where you supply the tunnel token and server certificate yourself. MCP tunnels on Claude Platform are in research preview and need an access request.